**What happens to history when an organization leaves its parent?**

Say a child organization leaves its parent in mid-October. A parent-level query made afterward for September shows none of that organization's Claude usage, although it was linked all month. The reverse holds for a newcomer, whose usage from before it joined is included. The Usage and Cost Analytics API (beta) behaves this way because a report covers whichever child organizations the parent has when the request is made. Separately, it excludes children with HIPAA readiness enabled without flagging that in the response.